Outside counsel emails a product lawyer a short note about a new agency rule. It did not arrive through any of her automated alerts, and she wants to know which company policies it touches. The regulatory-legal plugin in Anthropic's claude-for-legal repository handles this through manual entry. The feed configuration template that its setup interview writes into the config marks it as on:

```markdown
**Manual entry:** Enabled — paste any regulatory development to trigger diff + gap tracking.
```

She pastes the note into the conversation. That triggers a policy diff, a comparison of the development against her company's policy library, and gap tracking for anything the comparison flags. No feed subscription is needed for this to work, so items from a newsletter or a legal news service can go through the same route.